**Q:** Inherited a Claude coding agent. Its opening prompt demands a plan file, a re-read after each edit, and the full test suite after each change. Easy savings if I strip that out?

**A:** Possibly, but a measured case with those same three rituals produced no savings. That dated opener looked, on audit, like an obvious cost win, since each instruction seemed to inflate the number of turns. The cleaned version saved nothing. Per-run cost was bound by turn count and by context growth, and the opener's text was not what set it. Treat this as one result that shows the shape of the risk: test the stripped prompt on your own eval, with the model frozen, before you book any reduction in Claude API cost.